**Release Notes in Review: Anthropic's Tool Updates of February 17, 2026**

**New tool versions.** Anthropic shipped new versions of its web search and web fetch tools alongside Claude Opus 4.6 and Claude Sonnet 4.6. The main addition was dynamic filtering: during a web search, Claude natively writes and executes code that filters the results before they reach the context window. Anthropic presented this as an improvement in both accuracy and token efficiency.

**Identifiers.** A Claude API request uses the new versions by naming them in its `tools` array:

```json
"tools": [
  {
    "type": "web_search_20260209",
    "name": "web_search"
  },
  {
    "type": "web_fetch_20260209",
    "name": "web_fetch"
  }
]
```

In Anthropic's example request, the `model` field is set to `claude-opus-4-6`.

**General availability.** The same day, five tools intended to help agents with token-intensive tasks became generally available on the Claude Platform. They were code execution, memory, programmatic tool calling, tool search and tool use examples.

**Customer report.** Quora operates Poe, one of the largest multi-model AI platforms, where millions of users reach over 200 models through one interface. Its internal teams tested Opus 4.6 with dynamic filtering. According to Gareth Jones, Product and Research Lead at Quora, the combination "achieved the highest accuracy on our internal evals when tested against other frontier models."